**If one compaction mode is missing for Claude Fable 5.2 on Bedrock, can't I just swap to another, like keep-tail instead of background?**

Swapping among them doesn't get you to documented ground. Compaction is in beta on Amazon Bedrock as a platform, but Bedrock serves Claude Fable 5.2 and Claude Mythos 5.2 only on `bedrock-runtime`, so the platform-level status doesn't settle what they support. Anthropic's docs list neither model on Bedrock for on-demand compaction, background compaction, keep-tail compaction or the tool runner compaction helper. All four fall under the same warning, so don't count on any of them for these models on Bedrock. If your application needs a feature that its platform doesn't support, use the first-party Claude API surface or take a different approach.